**Telemetry destinations in Anthropic C# SDK 13.22.0**

Telemetry destinations became available outside beta in Anthropic C# SDK 13.22.0, released on 2026-12-16. The beta resource changed at the same time: its deprecated fields were removed, it stopped sending a beta value by default, and it took on the same fields as the generally available API. Two reads need updating. The fields `last_error`, `last_error_at` and `last_success_at` sit under `delivery_health.traces` instead of directly under `delivery_health`, and the API's response to a delete has `telemetry_destination_id` instead of `id`.